**Q: Who is Prosper Global, and what does it use Claude for?**

Prosper Global is a large humanitarian organization based in North America that runs more than 200 programs across 30+ countries. A Claude for Nonprofits case study on claude.com describes its use of Claude in CARM, the Community Accountability Reporting Mechanism. CARM is the channel through which the people Prosper Global serves can ask a question, make a suggestion, or report that something has gone wrong. According to the case study, Claude helps CARM teams with three jobs: translating that feedback, tagging it by theme, and grading it for severity, in a fraction of the time the work once took. At the time of the case study, this use was still in a testing phase.